**Typing an approval handler in TypeScript**

A TypeScript application on the Claude Agent SDK that asks users to approve tool calls defines an async function of three parameters and supplies it under the `canUseTool` key of the query options. Besides the tool name and input, the function gets an `options` object holding `signal`, an `AbortSignal` for cancellation, and an optional `suggestions` array of `PermissionUpdate` entries. The annotation for such a function is `CanUseTool`, available from `@anthropic-ai/claude-agent-sdk`. The handler below denies every request until a real prompt is added.

```typescript
import type { CanUseTool } from "@anthropic-ai/claude-agent-sdk";

const handleToolRequest: CanUseTool = async (toolName, input, options) => {
  return { behavior: "deny", message: "User declined" };
};

const options = { canUseTool: handleToolRequest };
```